# Decision guide: `Marketplace "<name>" not found` in Claude Code

Claude Code installs plugins from catalogs called marketplaces. When `/plugin install` in a session answers `Marketplace "<name>" not found`, the right response depends on what you put after `install`.

**You passed `<plugin>@<name>`.** The line names a marketplace that Claude Code doesn't have under that name. Work through three questions.

1. *Did you already add this marketplace?* Compare the spelling in the install line with the output of `/plugin marketplace list`.
2. *Does the name start with `claudeai-`?* Such a marketplace is hosted on claude.ai, and you add it by name from your shell:

   ```shell
   claude plugin marketplace add --claudeai <name>
   ```
3. *Is it any other name you haven't added?* The install line doesn't say where the marketplace is hosted, and Claude Code has no index in which to look the name up. Ask the person who sent the line for the source, which is a GitHub `owner/repo`, a git URL, or a path. Add it with `/plugin marketplace add <source>` and run the install line again. A marketplace that someone sends you is third-party, so review the plugin before you install it.

**You passed a git address such as `owner/repo`.** Type the command while Claude is idle, and leave any username out of an `https://` address. Before v2.1.337, Claude Code showed this message even when the command was typed, so typing it doesn't help on those versions.

**You passed a path.** Name the plugin in the command and supply the path through the `--marketplace` option. The shell form of that option looks like this:

```shell
claude plugin install <plugin> --marketplace <source>
```